**When I look over the server's tools for an evaluation, I assume I should call each one right away to see what it does?**

Not at that point. In the mcp-builder skill's evaluation guide (anthropics/skills), step 2 is Tool Inspection: you inspect the MCP server directly, list its tools, and study their input/output schemas, docstrings and descriptions, all without calling the tools themselves at this stage. Step 3, Developing Understanding, then has you repeat step 1 (reading the API documentation) and step 2 multiple times, refining your understanding and thinking about what tasks you want to create. The goal is tasks that are reasonable and realistic but very challenging. Actually using the tools comes in step 4.